**Q: Minimum fields for an R4 Observation? And how do I mark one as a vital sign?**

Two fields are required, `status` and `code`, per the resource examples reference in the `fhir-developer` skill of Anthropic's Claude for Healthcare plugin. Its vital-signs sample marks the Observation by setting `category` to the code `vital-signs` from `http://terminology.hl7.org/CodeSystem/observation-category`. The same sample identifies the patient through a `subject` reference, gives the time in `effectiveDateTime` and carries the measurement in `valueQuantity`:

```json
{
  "resourceType": "Observation",
  "status": "final",
  "category": [{"coding": [{"system": "http://terminology.hl7.org/CodeSystem/observation-category", "code": "vital-signs"}]}],
  "code": {"coding": [{"system": "http://loinc.org", "code": "8480-6", "display": "Systolic blood pressure"}]},
  "subject": {"reference": "Patient/123"},
  "effectiveDateTime": "2024-01-15T10:30:00Z",
  "valueQuantity": {"value": 120, "unit": "mmHg", "system": "http://unitsofmeasure.org", "code": "mm[Hg]"}
}
```